Whenever a car dealership's chat assistant measures a conversation's length, its code subtracts one from a home-made counter of replies allowed per minute. On busy Saturdays the counter hits zero early and shoppers wait for no reason.

The bookkeeping is wrong. On the Claude API, token counting (`messages/count_tokens`, the free endpoint that estimates a request's input tokens) and message creation have separate, independent rate limits. A counting call takes nothing from the allowance for creating messages, and a created message takes nothing from the allowance for counting.

The fix is two counters. One tracks message creation. The other tracks counting calls against the requests-per-minute limit of the dealership's usage tier, which is 5,000 on Start, 10,000 on Build or 20,000 on Scale.